**Pitch me: four concrete reasons to pick `ant` over `curl` for the Claude API.**

`ant`, the Claude API's command-line tool, improves on raw `curl` calls in these four ways:

1. **Request bodies.** You build them from typed flags or from YAML on stdin, so there is no JSON to write by hand.
2. **File contents.** An `@path` reference inlines a file's contents into a string field.
3. **Response fields.** The built-in `--transform` query extracts the fields you want, which removes the need for a separate tool such as `jq`.
4. **Lists.** List endpoints are paginated automatically.

Here are typed flags in a Messages API call:

```bash
ant messages create \
  --model claude-opus-5-6 \
  --max-tokens 1024 \
  --message '{role: user, content: "Hello, Claude"}'
```